**My tools want lowercase paths and filled-in defaults. How do I normalize Claude's arguments without upsetting thinking replay?**

Normalize a copy, run the tool with it, and leave the original alone. The history you send back to the Claude API must echo `tool_use.input` exactly as received. In Python, with `normalize` and `run_tool` as your own functions:

```python
import copy

args = normalize(copy.deepcopy(block["input"]))
result = run_tool(args)
# block goes back into messages untouched
```

Preserved thinking verifies that the conversation before each replayed `thinking` block is unchanged. An old `tool_use.input` that was re-encoded or normalized on replay counts as a change, diagnosed as pattern `tool_use_rewritten` with kind `blocks_modified`. Input normalizers and `to_dict` calls on tool calls are the places to inspect.